**Q: On a 2026-07-28 MCP connection, what does `server/discover` give me, and where is the server's name?**

On a modern connection (one using the 2026-07-28 MCP revision), `server/discover` supplies three things: `capabilities`, which includes `extensions`; `instructions`; and the list of `supportedVersions`.

The server's name and version arrive separately, in the result's `_meta` under this key:

```text
io.modelcontextprotocol/serverInfo
```

This applies only to modern connections. In the MCP Inspector, the default `legacy` protocol era connects with a plain `initialize` and does no probing, so set the server's era to `auto` or `modern` when you want to see what `server/discover` returns.